Verifying an answer about a long manual is much easier when every statement comes with the passage it rests on. Claude can supply that: given documents in a request, it can answer a question and hand back the precise text behind each claim, ready for a developer to audit or to display next to the answer. The Claude API feature that produces these supporting passages is citations, and every active Claude model supports it.